**Claude TypeScript SDK + Zod: what do I import, and where does the schema go in the request?**

Import the `zodOutputFormat` helper from `@anthropic-ai/sdk/helpers/zod`. Wrap your Zod schema with it, put the result in `output_config.format`, and send the request with `client.messages.parse()`. This turns on JSON outputs, the structured outputs feature that makes Claude's response follow your schema.

```typescript
import { z } from "zod";
import { zodOutputFormat } from "@anthropic-ai/sdk/helpers/zod";

const Recipe = z.object({ title: z.string(), vegetarian: z.boolean() });

const client = new Anthropic();

const response = await client.messages.parse({
  model: "claude-opus-5-6",
  max_tokens: 1024,
  messages: [
    { role: "user", content: "Describe this dish: lentil soup with cumin." }
  ],
  output_config: { format: zodOutputFormat(Recipe) }
});
```

The typed result is then available as `response.parsed_output`.